Pull request tracking in Claude Code Desktop, the Code tab of the Claude desktop app, begins after a pull request (PR) is opened. From then on, Claude Code monitors the PR's CI check results, and it can automatically fix failures. The Code tab where this happens is available on Pro, Max, Ultra, Team, and Enterprise subscriptions.